The "spend by project or tag" page in claude.ai, at claude.ai/admin-settings/usage/projects, gives totals or a CSV file with no code to write, for the periods that the page offers. Its totals include tags on chats and sessions. It is the no-code alternative to the beta project and project tag reports that the Usage and Cost Analytics API offers Claude Enterprise organizations. Setting a spend limit on each member is a different job, handled by the Spend Limits API.